**`code_execution_20260521`: the tool that runs Agent Skills**

`code_execution_20260521` is the type of the code execution tool that Agent Skills depend on in the Claude Messages API. A skill, meaning a package of task instructions and files, executes as code inside the container. The `container.skills` list only selects which skills are available there, so it is insufficient alone. Each request also declares the tool, with the name `code_execution`:

```python
tools=[{"type": "code_execution_20260521", "name": "code_execution"}]
```